**The active profile: last resort for the Anthropic Terraform provider**

The active profile is the sixth and final place where the Anthropic Terraform provider looks for a credential. It is used only after five earlier places turn up nothing: the provider block's `profile`, `api_key` or `auth_token` argument, `ANTHROPIC_API_KEY`, `ANTHROPIC_AUTH_TOKEN`, the profile named by `ANTHROPIC_PROFILE`, and the federation environment variables. The opposite end of the lookup is the provider block, whose credential beats all the others:

```hcl
provider "anthropic" {
  organization_id = "00000000-0000-0000-0000-000000000000"
  profile         = "platform"
}
```